A board-game rules referee streams its rulings to players and allows a backup model. Its developer currently learns that the backup answered only when the next turn fails. With Claude API message threads (beta header `message-threads-2026-08-12`), where each turn continues from the previous response `id`, the response itself carries the signal.

Check each response in this order:

1. Read `stop_reason`. With `"refusal"` or `"schema_enforcement_failed"`, don't continue; those cases need a new thread.
2. Otherwise, search `usage.iterations` for a `fallback_message` entry. Since the referee streams, it reads this from the final `message_delta` event.
3. With no such entry, continue the thread as usual.

When the entry is present, server-side fallback was used and a fallback model wrote the ruling. The API stores no such turn, so the app sends the full conversation in a new create request instead of continuing.